**Q: I've built plenty of Windows apps but never with the Zoom Video SDK. What mechanism am I expected to use for UI threading, and does it depend on which framework I pick?**

It does depend on the framework. The Zoom plugin's UI Integration Guide for Zoom Video SDK Windows, in the anthropics/knowledge-work-plugins repository, lists one UI threading mechanism for each of its three approaches:

- In a Win32 app written in native C++, the Win32 message loop handles UI threading.
- A WinForms app written in C# uses `InvokeRequired`.
- For a WPF app, also in C#, the mechanism is `Dispatcher`.

WinForms and WPF share a language and both need a C++/CLI wrapper around the native SDK, yet their threading mechanisms differ, so moving an integration from one to the other means switching between `InvokeRequired` and `Dispatcher`.